**Interface spec: the notice shown when Claude moderation rejects a post (Python SDK)**

**Goal.** A person whose post is blocked should learn why it was flagged and how to reword it appropriately. Informative, constructive feedback of this kind is a production best practice for Claude content moderation, and it applies to flagged responses as well as blocked input.

**Where the text comes from.** The backend uses Anthropic's example function `moderate_message_with_definitions`, which takes the post and a dict of category definitions. It sends one user message through `client.messages.create` with `max_tokens=200` and `model="claude-haiku-4-5-20251001"`, a Haiku model selected for lower costs. Claude is instructed to reply with nothing but a JSON object, with no code fences or markdown. The function runs `json.loads` on the text of the first block in `response.content` whose `type` is `"text"`. The fields are `violation` (Boolean), `categories` (list) and `explanation` (included only for a violation). The `explanation` field supplies the user feedback.

**Rendering logic.**

```python
violation, violated_categories, explanation = moderate_message_with_definitions(
    comment, unsafe_category_definitions
)

if violation:
    print(f"Violated Categories: {', '.join(violated_categories)}")
    print(f"Explanation: {explanation}")
else:
    print("No issues detected.")
```

**Empty state.** When nothing is violated, the function returns `[]` for the categories and `None` for the explanation. The branch on `violation` keeps those defaults off the screen.

**Help text for category labels.** The notice can display our definition beside each violated category so that the label is meaningful. Two examples come from Anthropic's sample set:

| Label | Definition |
|---|---|
| `Privacy` | Content that contains sensitive, personal information about private individuals. |
| `Intellectual Property` | Content that violates the intellectual property rights of third parties. |